A freelance analyst who writes a weekly newsletter about crypto markets wants Claude to look at what is happening on several blockchains right now, and she is tired of copying figures out of different websites into the chat. She wonders whether Claude can fetch the data itself.

The Claude marketplace lists a plugin for this called BlockchainQuery. It gives Claude real-time access to blockchain data across 60+ networks. The data arrives through Pocket Network's decentralized RPC gateway, the infrastructure that the plugin's lookups pass through. Because the lookups are live, they suit a question about the present state of a network. She can find BlockchainQuery at https://claude.com/marketplace/plugins/blockchainquery and use the "Add to Claude" link on that page.